Setting `strict: true` on tools enables strict tool use on Claude Platform. It runs on the same grammar pipeline as structured outputs, the feature that makes Claude's response follow a JSON schema, and falls under the same qualified Zero Data Retention (ZDR) eligibility. Prompts and Claude's outputs are not stored, while the JSON schema alone is cached for up to 24 hours since last use. Restrictions apply to Covered Models.